A partner reads the firm's NDA playbook and notices what it leaves unsaid. It lists the rules, but it doesn't show how bluntly her associates phrase a comment or when they call an issue serious rather than minor. She wants Claude's reviews to sound like the team and to rate problems the way the team does.

While setting up a contract review Project in Claude, she can add sample redlines or review comments from completed reviews. These examples help Claude learn the team's commenting style and its severity calibrations, meaning how the team matches risk levels to issues.

Samples are optional context. The required materials remain the playbook or guidelines, a standard template and any lists of prohibited or flagged terms, and the finished reviews supplement them when she has some available.